**"On" versus "recording" for Access Transparency**

*Access Transparency went on for our workspace twenty minutes ago. Is everything logged from that moment?*

Not necessarily. In the organization that carries your Enterprise Frontier Safeguards (EFS) customers' traffic, Access Transparency (the Compliance API record of access to your data by Anthropic personnel) begins recording up to 2 hours after it turns on. Access during that window might get no record. Creating a fresh workspace doesn't remove the delay: one created with EFS on has Access Transparency on ahead of its first request, yet recording can still begin up to 2 hours later. This applies on Claude Platform, Claude Platform on AWS, and Claude Models on Google Cloud (Anthropic managed).